**Comparing the two halves of the Myrealtrip and AICX talk at Code with Claude**

The Code with Claude session planned by Myrealtrip and AICX had two parts, one about a piece of software and one about the people who build software. Its description on claude.com linked them by promising to apply "the same lens" to both.

| | First part | Second part |
|---|---|---|
| Subject | Airline refund fee calculation, used as a case study | Teams |
| Starting condition | A large language model (LLM) was asked to handle the math | The bottleneck had moved from writing code to deciding what to ship |
| What the presenters promised | To share how they solved the problems that surfaced | To discuss what an AI-native operating model looks like |
| Framing | An account of problems that they reported having solved | A topic for discussion |

In the first part, the presenters were to look back at their own work. By their account, handing the refund fee arithmetic to an LLM brought out trouble with latency (response time), consistency (getting matching answers to matching inputs) and testability (being able to verify results). The description states that these were solved but does not lay out the method.

The second part changed the unit of analysis from a calculation to a team. An operating model is the way that an organization arranges its work and decisions, and Myrealtrip and AICX intended to consider an AI-native one for the case where choosing what to ship, rather than producing code, is the limiting step.

Other sessions on the same Code with Claude agenda included "The last mile is the spec," presented in Japanese by Hitoshi Tsuyuki and Sumiki Hori of Tsukumo Labs Inc., and "What happens when domain experts can finally build," by Jason Tangen of the University of Queensland.